**The /update skill**

`/update` is a skill that ships with the Productivity plugin for Claude Cowork. It does three things: it logs what landed, it logs what slipped, and it queues tomorrow's opener, meaning what the next day begins with. In Claude Academy's "Daily bookends" routine it writes the evening wrap, and its counterpart `/start` writes the briefing each morning.